**Adding tracing of Claude requests to a Rust project**

A Rust project with no OpenTelemetry SDK yet becomes ready to print spans for Claude requests after two Cargo commands:

```bash
cargo add anthropic --features opentelemetry-0_33
cargo add opentelemetry@0.33 opentelemetry_sdk@0.33 opentelemetry-stdout@0.33
```

The three crates in the second command supply the OpenTelemetry SDK and a console exporter, for projects that don't have that SDK. In the first, the Anthropic Rust SDK is installed with its OpenTelemetry feature, `opentelemetry-0_33`.